Two views of a Claude Managed Agents session can briefly disagree: the SSE event stream already says that the session is idle, while its queryable status has not caught up. A script that leaves its loop on `session.status_idle` and calls `sessions.delete()` or `sessions.archive()` on the next line sometimes falls into that gap and gets a 400, "cannot delete/archive while running." The remedy is to call `sessions.retrieve()` repeatedly first and proceed only once the status has left `running`. This timing problem is called the post-idle status-write race, and the poll does not account for open workflow runs.